**Q: Isn't the size cap for a Claude Code artifact 16 MiB? My page with lots of screenshots is around 20 MiB.**

The cap is higher than that, depending on your version. The rendered page of an artifact, the web page Claude Code publishes to claude.ai, must be 23 MiB or smaller. The 16 MiB figure is a version threshold: a page over 16 MiB requires Claude Code v2.1.348 or later. Your 20 MiB page fits the limit on v2.1.348 or later, and needs an update on anything earlier. When a publish fails for size, large embedded images are the usual cause, so look at those screenshots first if the page grows past 23 MiB.